Design systems in Claude Design, which keep projects consistent with an organization's brand, have two levels of permission. Anyone who has access to design systems can create one. Sharing a design system with everyone in the organization, and setting the default design system, are limited to an Owner or Primary Owner.